**How to add GitLab as a Claude Tag connector**

These steps are for an admin who wants Claude Tag to reach GitLab through the GitLab API.

1. **Create a token in GitLab.** Grant the `api` scope if Claude should both read and write, or `read_api` if it should only read. The token begins with `glpat-`.
2. **Open the connector form.** Go to **Organization settings > Claude Tag > Claude's connectors**, click **Add**, and select **GitLab**.
3. **Paste the token.** It goes in the field labeled **Claude's personal access token**. Despite the label, the field takes project and group access tokens as well.
4. **Check the host.** **Allowed websites** is preset to `gitlab.com`. If you run self-managed GitLab, switch to the form's **Advanced** tab and add your instance's hostname under **Allowed websites**.
5. **Settle the reach before saving.** The first credential added for a service from the **Claude's connectors** tab is on in every workspace and channel the moment it is saved. If GitLab should be available in fewer places, work out where the new connector applies first.
6. **Click Connect.** This saves the connector.

Two checks confirm the result. GitLab should now be listed on the **Claude's connectors** tab. Then, in any channel where the connector is on, start a new thread and send:

```
@Claude what can you access from this channel?
```

The reply should include GitLab.